**Two ways Syracuse University prepares its educators for AI**

Jeff Rubin, Senior Vice President and Chief Digital Officer at Syracuse University, told Anthropic in a customer Q&A that attention to students has crowded out a second task. "We've got to educate the educators," he said. He described two efforts that accompany the university's rollout of Claude.

| | Educational series | Communities of Practice |
|---|---|---|
| What it is | The university's means of showing faculty new approaches | Open forums created by the university |
| Who it is for | Faculty | Any faculty or staff member |
| Subject | How to change assessment in the age of AI | Cheating, mental health, sustainability, or whatever concerns participants about AI |
| What Rubin said of it | He had changed assessment in his own classes, and "It works" | Psychologists, education researchers and technologists take part, charged with helping create guidance and inform the community |

The two differ in direction. The series shows instructors how to assess differently, while the Communities of Practice give people a place to raise their own worries and help the university write guidance.

After describing the forums, Rubin told of one of the rollout's biggest detractors, a woman who had been genuinely worried that it would ruin education. She had recently sent a note saying she was excited about the future. Rubin's explanation, offered as his own belief, was that she had been heard, and that she had come to see the effort as being as much about educating her as about educating the students.